Bringing AI into a life sciences organization, where science is regulated, can follow three steps: lay the foundation, launch a pilot, and scale impact. This sequence was developed by Anthropic working alongside its customers, and Anthropic calls it a proven approach. The company describes it in the Enterprise AI Transformation Guide for Life Sciences.